**Q: Where does the ticket-deflector skill in Anthropic's small-business plugin get the owner's writing style from, and how closely is the draft supposed to follow it?**

It comes from a shared voice profile file. The skill's gotchas file tells Claude to read `../../../shared/voice-profile.md` first and then draft the customer reply in the owner's actual register, meaning the way that person really writes, rather than a generic professional tone. Two contrasting cases show how far this goes. A short, direct owner gets a short direct draft. A warm, chatty owner gets warmth, and their punctuation quirks are preserved rather than tidied away. The aim is a reply that sounds like the owner wrote it.